**`json.loads`, `sum` and `max` in a batch script**

`json.loads`, `sum` and `max` do the data work in this Python script, which a model such as Claude Opus 5.6 might write with programmatic tool calling on the Claude API (code execution version `code_execution_20260120` or later). Your tool `query_database` is awaited like a function and receives a dict of inputs. `json.loads` parses the JSON string it returns, `sum` totals each region, and `max` picks the leader. Only that leader is printed.

```python
regions = ["West", "East", "Central", "North", "South"]
results = {}
for region in regions:
    rows = json.loads(await query_database({"sql": f"<sql for {region}>"}))
    results[region] = sum(row["revenue"] for row in rows)

top_region = max(results.items(), key=lambda item: item[1])
print(f"Top region: {top_region[0]} with ${top_region[1]:,} in revenue")
```